Whose token authorizes a lookup of a customer's link status? In the Claude Platform OAuth beta, `GET /v1/user_profiles/{id}` is authenticated as the app's operator service account. You get that account's access token from your workload, under a federation rule with the default scope, `workspace:developer`. One pitfall appears when the token is stored in `ANTHROPIC_AUTH_TOKEN` for a cURL call: if the Anthropic SDK or CLI can see that variable, it takes the token in place of federation, so keep it confined to where cURL runs. The mechanism that supplies the token is Workload Identity Federation.